**Q: How does the Claude for Manufacturing daily report keep its counts from disagreeing with its own tables?**

Step 10 (Emit) of the `daily-production-report` skill tells Claude to build a figures block first, in code, and then write from it. Every count, total, percentage and "N of M" is printed from a computation run in that session and listed in the block with the filter that produced it. The prose and tables quote the block, and nothing is retyped from memory. The skill's example of the error this stops is "Thirty of the 39 events" written beside a log holding thirty-one. The block is required on every run, attended or not, and belongs to the structured data behind the report, so every number can be checked rather than taken on trust.